After fetching sensor readings from a greenhouse, a farm-monitoring app wants Claude to list any zone above a temperature limit first. The developer's workaround is to paste that request at the top of the readings, and Claude responds by treating it with suspicion.

On the Claude API, the readings travel in a `tool_result` block, and Claude is trained to handle instructions found inside tool results as potentially untrusted third-party content. A developer's own directions get flagged as prompt injection when they arrive that way, so they need to move out of the tool result. There are two places for them:

- A `user` turn that comes after the `tool_result` block.
- A mid-conversation system message, which is a system message sent partway through the conversation. This option works on supported models only.

With the request relocated, the `tool_result` holds only the sensor data.